**Two ways a Messages API request reaches the standard tier**

An organization with an existing Priority Tier commitment on the Claude API has a per-minute allowance of input and output tokens that are served ahead of other requests. With the commitment in place, Priority Tier is where its Messages API requests go unless something sends them elsewhere. Two things can send them to the standard tier, the best-effort default tier, and they are worth telling apart.

**Overflow.** When traffic exceeds the committed capacity, the excess requests fall back to standard on their own, with no code change or retry needed to make the switch. This is how `service_tier="auto"`, the default value, behaves: it uses priority capacity if some is available and other capacity if none is.

**Opt-out.** A developer can choose standard deliberately by setting `service_tier` to `"standard_only"`. The request then uses standard capacity alone and leaves the commitment untouched. In the Python SDK, with a commitment for Claude Opus 4.8:

```python
client = anthropic.Anthropic()

message = client.messages.create(
    model="claude-opus-4-8",
    max_tokens=1024,
    messages=[{"role": "user", "content": "Summarize this test log."}],
    service_tier="standard_only",
)
```

| | Overflow | Opt-out |
| --- | --- | --- |
| Trigger | Demand beyond the commitment | The caller's parameter |
| Setting | `"auto"` | `"standard_only"` |

In either case, the request runs outside Priority Tier, the tier that targets 99.5 percent uptime with prioritized compute. The `usage.service_tier` field in the response shows the assigned tier, for example `"priority"`.

The distinction applies only to commitment holders. Service tiers are legacy, Priority Tier cannot be used without a commitment, and Anthropic no longer sells commitments. Existing ones are honored through their contract end date.